**Q: What is SEP-1319 in the Model Context Protocol? Who wrote it, and did it ever get accepted?**

SEP-1319 is a Model Context Protocol (MCP) proposal titled "Decouple Request Payload from RPC Methods Definition". It is a Standards Track proposal, written by @kurtisvg and created on 2025-08-08. It lists no sponsor, and its pull request in the modelcontextprotocol repository is PR #1319. It was accepted: its status is Final, so the text is kept as a historical record of the design as accepted. The proposal itself restructures the MCP specification so that request payloads are defined separately from the RPC methods that carry them.